**Q: First time setting up an LLM gateway for Claude Code. My minimal test request fails, sometimes with an error mentioning the model and sometimes with a bare 404. Where do I look?**

The two results call for slightly different checks. If the error names the model, such as `claude-sonnet-4-6`, confirm that the gateway routes that name and that the provider serves it. In most gateway products the routing lives in a model list or routing table in the gateway's own configuration.

For any other `404`, check the URL path, which is `/v1/messages` for the Anthropic Messages API, and also check that the gateway routes the name. A successful test returns `200` with a `content` field.